**Q: When a shopper asks about returns, I look up the matching policy pages and send them to Claude with the question. Is there a name for this pattern?**

Yes, that is retrieval augmented generation (RAG), a technique that combines information retrieval with language model generation. Your order of operations matches it. At runtime, when a query comes in, information relevant to the input prompt is first retrieved from an external knowledge base or set of documents, which in your case means the policy pages. That material is then passed into the model's context window, the text it can reference while generating, along with the original query. The model uses the retrieved information to guide the output it writes for the shopper.